Redelivery of one spawn request must produce at most one runner in a Claude Code self-hosted environment, a public beta for Team and Enterprise plans, while a re-request for the same session must still be able to create a workload. Naming workloads after the session breaks the second case, because the session ID repeats and the name is taken as long as the first workload exists:

```bash
name="runner-${CLAUDE_RUNNER_SESSION_ID}"  # wrong dedup key
```

`CLAUDE_RUNNER_ACCOUNT_ID` is also unsuitable for deduplication. The `spawn-runner` hook should build a deterministic name, which the platform rejects when repeated, from the per-request key that is safe in Kubernetes resource names: `CLAUDE_RUNNER_ORDER_ID`.